**Someone drops a file into the Zoom meeting chat. How does my Windows app hear about it, and can it track progress?**

File transfers are reported through the listener you already use for chat. `IMeetingChatCtrlEvent`, the Zoom Meeting SDK's chat event interface, has three callbacks for them. `onFileSendStart` reports that a file send has started and passes an `ISDKFileSender*`. `onFileReceived` reports a received file and passes an `ISDKFileReceiver*`. For progress, `onFileTransferProgress` passes an `SDKFileTransferInfo*`. The Windows chat example in the Zoom plugin for Claude (anthropics/knowledge-work-plugins) declares them in its listener class like this:

```cpp
virtual void onFileSendStart(ZOOMSDK::ISDKFileSender* sender) override;
virtual void onFileReceived(ZOOMSDK::ISDKFileReceiver* receiver) override;
virtual void onFileTransferProgress(ZOOMSDK::SDKFileTransferInfo* info) override;
```